**Q: I thought uploading a plugin version was just staging it. Does it actually go out to members right away?**

In the Claude Enterprise Plugins API, that depends on whether the plugin is pinned, meaning fixed to a chosen served version. The plugin's `served_version_pinned` field shows this.

For an unpinned plugin, an upload isn't staging: the new version is normally served as soon as it is stored. When content scanning is on, members can lose the plugin as a result.

A pinned plugin behaves as you expected. The upload is stored but not served until someone chooses it, for example by setting `served_version_id` with `POST /v1/organizations/plugins/{plugin_id}`. That request itself pins the plugin, and a pinned plugin cannot be unpinned through the API or in claude.ai.